**Which ID from an Anthropic SDK OpenTelemetry span do I send to support? And can I separate traffic by workspace?**

Quote `anthropic.request.id`. It holds the value of the `request-id` response header and looks like `req_011Cg1MqD5J9qv8hW8Nr9hJ6`. Don't confuse it with `gen_ai.response.id`, which is the message's `msg_` ID.

The request ID is also a join key. The Claude API emits its own span of kind SERVER for each request, and joining on `anthropic.request.id` pairs it with the SDK's CLIENT span. API spans are available on the Claude API only, and they reach your backend through a destination registered in the Console.

For workspaces that share one backend, split traffic using `anthropic.organization.id` and `anthropic.workspace.id`. Both SDK and API spans are in beta, so names can change between versions.